Feedback loops that strengthen worker retention and job satisfaction are often out of reach for small business owners, a Claude case study says; most of the businesses it discusses lack the HR teams that larger companies rely on to hear their people. To close that gap, one community lender had Claude synthesize workers' anonymized feedback and shared the results with owners. The lender credited with this in the case study is Pacific Community Ventures (PCV).